**Five mistakes when assembling an eval for a Claude application**

An eval combines input examples, a harness that runs the Claude-powered app on each one, and a grader that scores each output. These errors arise while gathering those parts.

**Starting from zero without looking.** A spreadsheet of test cases, a scoring function or a batch script may already exist. Take stock of all three kinds of piece, reuse what is there, and build only the gaps.

**Replacing working code to get a report.** The eval report has one contract: `results.jsonl` and `traces/` in the shape that it expects. A thin adapter on the existing harness can emit those, so swapping the harness for a new scaffold is the wrong move. An existing grader likewise gets wrapped and not rewritten.

**Matching against a contestant's answers.** When the expected outputs came from one of the models being compared, scoring by match to those references rewards imitation of that model. Migrations are the prime case, with the incumbent model as the origin. Use a rubric judge (scoring against criteria) or a pairwise judge (comparing two outputs), or have a human verify a sample first.

**Building on data that must be deleted.** Production transcripts have the highest fidelity, yet an eval resting on data that the team cannot keep cannot be re-run next quarter. A synthetic set that can be kept and re-run is the better asset in that situation.

**Synthesizing with no anchor.** Inputs generated without any real examples behind them turn out simplistic. Correcting them afterwards takes more of the owner's effort than writing the cases would have taken.